**Why an agent's usage totals come out wrong**

An application that adds up output tokens from assistant messages, ignores failed runs, or treats every input token as the same price will report inaccurate usage. Those three mistakes match the three things the Claude Agent SDK asks developers to account for when tracking cost: the placeholder output count on assistant messages, the tokens spent by a failed conversation, and cache token pricing. Even with all three handled, the SDK's `total_cost_usd` field remains a client-side estimate and is not authoritative billing data.